`@claude review` is the comment that retrieves a review which Claude Code's Code Review feature skipped for budget reasons. Post it on the pull request after the budget has been restored. The usual conditions for comment commands apply to this request too, which means the person commenting needs write access to the repository.